**Review holds the post, not the action**

Holding a result for review in Claude Tag keeps it out of the Slack channel until the member approves, but any action Claude took along the way with the member's own claude.ai connector, like creating a ticket, has already happened and stays done. To get a question before the tool runs each time, an Owner changes that tool's permission, and the change covers both Slack and everywhere else members use the connector in Claude. The Owner goes to **Organization settings > Connectors** at `claude.ai/admin-settings/connectors` and chooses **Always ask**.